`BulkUpdateIssuesSchema` appears in `shared/src/schemas/issue.ts` in the Canopy build plan, `prompts/canopy/BUILD_PLAN.md`, which describes a JIRA-like app in Anthropic's archived `riv2025-long-horizon-coding-agent-demo` repository. The Zod schema has two fields. `issueIds` is an array of UUIDs with at least one entry, and `update` is an object validated by `UpdateIssueSchema`, the schema for changes to an issue.

```typescript
export const BulkUpdateIssuesSchema = z.object({
  issueIds: z.array(z.string().uuid()).min(1),
  update: UpdateIssueSchema,
});
```